A new version of a language-learning app went out an hour ago, and release manager Wei Ling Danjuma wants to know how bad things are right now. She has three questions: how serious each error is, how much users are affected, and where to click for the full record.

The Sentry plugin for Claude Code covers all three, according to its listing in the Claude plugin marketplace. The listing says the plugin provides real-time access to the user's error data. That data comes with severity indicators, which speak to seriousness, and user impact metrics, which speak to the effect on users. It also comes with direct links to Sentry issues, so Wei Ling can go from Claude Code to the issue in Sentry.

The plugin gets this data by connecting to the user's Sentry environment and is queried in natural language.